**Turning off Claude's standing work in a Slack channel**

Claude Tag, in beta on Team and Enterprise plans, lets Claude schedule follow-ups and check in on its own in Slack, so a channel can have standing work attached to it. To see that work and switch it off, you do not need to leave the channel. Tag Claude there and ask about its triggers, with this message: "@Claude what triggers do you have set up here?"